A newsroom has written a file of headline rules for its Claude-based editing agent: length, tense, banned puns. The editor who is revising that file has one question, which is whether the rules themselves produce better headlines when the model has them in front of it.

The file is a skill, or instruction file, and the `/claude-api hillclimb` workflow confirms how it reaches the model during the eval. For the editor's question, the eval should append the file directly into the system prompt. That wiring isolates "is the content good?", so a change in score reflects the text of the rules.

It does not test whether the model finds and uses the file in the real app. That requires loading it through the app's skill-discovery path, which is an equally valid but different measurement. The eval runner must implement whichever wiring was chosen.